`calendar:write` and `calendar:write:admin` list no get, list or freebusy query APIs in the Zoom plugin's classic OAuth scopes reference, part of Anthropic's knowledge-work-plugins repository. Those calendar retrieval APIs appear only under `calendar:read` and `calendar:read:admin`. The Account category is arranged differently: `account:write:admin` includes get APIs such as "Get account settings" and "Get locked settings" next to its update APIs.